**Shift handoff: Docker Compose host running self-hosted Managed Agents**

Two risk detection items on our self-hosted Claude Managed Agents server are open for the next shift. Please search the log before restarting anything:

```bash
docker compose logs migrate cma-server
```

The cluster team's equivalent on Kubernetes is `kubectl -n cma-server logs -l anthropic.com/role=server --tail=-1 --prefix`.

**Item 1: risk detection is gone from the console.** I found `risk_detection.serve` set to `false` in the settings file. The fix is to remove the setting and apply the change. Our `.env` also has a `CMA_RISK_DETECTION__SERVE` line. Delete it, and follow the Docker Compose restart step.

The startup log additionally contains `the database has not applied`, so the migration has to run again:

```bash
docker compose up -d
docker compose restart cma-server
```

I held off because my shell exports proxy variables. `docker compose up` belongs only in a terminal where no `ANTHROPIC_`, `CMA_`, `SSL_CERT_`, or proxy variables are set. Use the same `COMPOSE_FILE` value or `-f` options that started the stack.

When the server is back, read the startup log once more. `lacks privileges` or `could not be checked` would mean that the servers' database role needs privileges on the new tables. `risk_detection.serve stays off` would point to a setup for several tenants or one that rejects calls with no workspace.

**Item 2: last week's missing email.** Tomas reports that a daily check found new high-risk sessions and completed with `mail` settings in place, yet nothing arrived. Since an email appears to have been due, send a test email and search the log for `risk detection email` and `refused some addresses`.